**I added `resumption` to my Claude API requests and the SDK's fallback middleware now returns errors. Bug?**

No, that is expected. The SDK fallback middleware returns an error for any request that enables Resumable Messages, the beta for resuming paused turns (header `resumption-2026-10-08`). It also doesn't work together with the SDK's automatic resuming.

Use server-side fallback instead, where it is available. One limit applies when the SDK resumes turns automatically: a single turn can span several requests, and only the first request of that turn can fall back on the server. The resuming requests that come after it can't, so don't count on server-side fallback for the later parts of a long turn.